**Engineering workflow at League: micro-sprints, Swarm and review triage**

After adopting Claude across the company, the healthcare company League reorganized how it builds software. Anthropic's case study on League describes three changes, which cover planning, larger builds and code review.

The first change was to the unit of planning. Two-week sprints gave way to micro-sprints, in which a pod of three or four people scopes a piece of work, builds it and lands production-ready code behind a feature flag in a single sitting. Dan Galperin, League's CTO and co-founder, put it this way: "What we would have called two weeks of scope, we now practice doing in three hours."

Larger builds go to Swarm, League's internal orchestration tool, which runs overnight autonomous coding sessions. A lead agent breaks the job into parts and spawns a team of agents that execute them in parallel through the night. The next morning an engineer reviews what the agents produced. The case study calls Swarm built on Claude Code in its summary of results and built on the Claude Platform in its narrative.

Review was the third concern. To prevent it from becoming the bottleneck, a principal engineer at League built a Claude-based bot that triages every pull request on two criteria: the scale of the change and the risk.

The case study also reports engineering results. In the four months after the Accelatron, League's 48-hour company event in March, the AI-authored share of its code rose from roughly 70% to 98%, a figure tracked on the company's engineering metrics platform. Engineers merged roughly two to three times as many pull requests per week as they had before the Claude rollout.